Stitching code is the buggiest part of a subtitle-translation pipeline. It cuts each season's scripts into pieces, because one reply cannot hold everything, then glues the results together overnight.

The Message Batches API can remove some of that cutting. With the beta header `output-300k-2026-03-24`, output can reach 300k tokens on these models: Claude Opus 5.5, Claude Opus 5, Claude Sonnet 5.5, Claude Sonnet 5, Claude Haiku 5.5, Claude Opus 4.8, Claude Opus 4.7, Claude Opus 4.6 and Claude Sonnet 4.6.

Three conditions apply. The feature is in beta, it concerns batches rather than the synchronous Messages API, and the model must be one of those nine. Claude Mythos 5.1 is not on the list, and its stated maximum output is 128K tokens, the synchronous limit.